**Same folder, same namespace, new Helm release: fine for another MCP tunnel?**

*I'm naming a new Claude Enterprise MCP tunnel stack `mcp-tunnel-3` and planned to reuse the current install's namespace and working folder.*

Change both. On Helm, the new install's name is used for the release and for the namespace, so each would be `mcp-tunnel-3`. The Secret that holds the certificates takes that name too, which matters when you look it up later.

Start in a new directory. The existing install has its own `values.yaml` and `rendered.yaml`, and a separate directory lets it keep them. For this new install only, replace `mcp-tunnel` with `mcp-tunnel-3` in every step and command, in setup and afterward. Whatever name you pick should contain `mcp-tunnel`.